**Are added files uploaded or indexed in Claude for Government?**

When a Claude Desktop user in a Claude for Government deployment groups files with instructions, links, and folder references, none of it goes into a server-side store, and no index or vector copy of the files is built. The files stay on the local disk, and Claude's file tools read them on demand. What Claude does read travels to the model endpoint through the Claude for Government service as part of an inference request, which isn't kept. The feature is the project, and its data is saved in the device's application data directory.